**Q: I'm making raw HTTP calls to Claude in Microsoft Foundry and have a Microsoft Entra ID token. Does it go in `x-api-key`?**

No, `x-api-key` and `api-key` are the headers for API keys. An Entra ID access token travels as a bearer token:

```text
Authorization: Bearer {TOKEN}
```

Before that works, Entra ID authentication has to be enabled on your Foundry resource. The order is to enable it, obtain an access token from Entra ID, and then send the header to your endpoint, `https://{resource}.services.ai.azure.com/anthropic/v1/*`. Entra ID is the method to choose when you want Azure role-based access control (RBAC) to govern access and want it integrated with your organization's identity management.